**Q: We route traffic across several Claude models. If I switch `model` on a request that points at a stored screenshot, could the file reference stop being supported?**

For a screenshot, no: images are supported on all current Claude models. The general rule for the Files API is that the file type decides. Referencing a `file_id`, the ID returned when you upload a file, works in a Messages request on every model that supports that type of file.

Other types need a check before you add them to the router. Model support for PDFs is documented with the PDF feature, and model support for other file types used with the code execution tool is documented with that tool. Confirm each model that you route to against those lists.